Every quarter, Aisha screenshots the admin settings of dozens of business applications and compares them with the last set to see what changed. Claude Enterprise is the newest addition, and she wants to stop stitching together formats by hand.

Obsidian Security extracts posture and activity data from the Claude Compliance API and from 200+ other applications, then normalizes it. Enterprise customers use the normalized data for continuous governance, drift detection, and identifying and investigating potential threats. For Claude Enterprise, the Compliance API's activity feed covers user logins, admin actions, and configuration changes. The API is also available to Claude Platform customers, without conversation content.

Aisha cannot switch the API on herself unless she is the Primary Owner, who enables it from Organization settings > API. An access key is created on that page, and the instance is then connected to Obsidian.